`extract_form_field_info.py` is a script in the pdf skill of Anthropic's anthropics/skills repository that creates a JSON file listing a PDF's fillable form fields. It takes the input PDF and the output JSON path:

```
python scripts/extract_form_field_info.py <input.pdf> <field_info.json>
```

Entries in the list carry a `field_id`, which is a unique ID for the field, and a `page` number that counts from 1. The `type` is one of "text", "checkbox", "radio_group" or "choice". The general entry format also includes `rect`, the field's bounding box.